# Choosing how to clear Claude Code data when a developer leaves a HIPAA-ready organization

This guide is for administrators on Claude Enterprise plans whose organization has a Business Associate Agreement with Anthropic and the HIPAA configuration applied. Claude Code (local mode), meaning sessions in the terminal or in the Code tab of Claude Desktop, stores session data on each developer's computer. Securing and deleting it is the organization's responsibility.

| Action | Effect on local session data |
| :- | :- |
| Remove the developer's seat or account | Deletes nothing on the computer |
| Run `/logout` in Claude Code | Doesn't delete session data |
| Run `claude purge` | Removes most of it |
| Wipe the computer with a device management tool | Removes all of it |

**If most of the data has to go right away,** use the purge. Sign in to the computer as that developer, quit Claude Desktop completely, and exit every Claude Code session in a terminal or editor. Then run these commands in each environment the developer uses, such as Windows and WSL:

```bash
claude daemon stop --any
claude purge --all --yes
```

`claude purge` needs Claude Code v2.1.288 or later. On v2.1.126 through v2.1.287, the second command is `claude project purge --all --yes`. The purge leaves other data that can hold session content, including background session folders in `~/.claude/jobs/`, pasted text in `~/.claude/paste-cache/`, the Claude Desktop data folder, and Cowork data.

**If everything has to go,** for example because the departing developer's laptop will be reassigned, you can wipe it with your device management tool. Taking away the seat and logging out both leave the files in place, so neither replaces the wipe.